**On Azure infrastructure, outside the customer's tenant**

Prompts and completions can be processed on Azure infrastructure without inference running in the customer's own Azure tenant. In one Microsoft Foundry deployment type, available to Claude Desktop on 3P (third-party provider mode), Anthropic operates the inference service on Azure. Content that is retained, including anything flagged by Anthropic's safety systems for Anthropic's review, is stored on Azure infrastructure too. Microsoft Foundry calls this hosting option Hosted on Azure.